**Design note: the `INVALID_JSON` wrapper for Claude tool results**

Fine-grained tool streaming in the Claude API, switched on by a tool's `eager_input_streaming` field, delivers tool input without buffering or validating it. A client can therefore end up holding text that its JSON parser rejects. The recommended way to hand that text back to Claude is a small object:

```json
{
  "INVALID_JSON": "<the unparseable input you received>"
}
```

*Why wrap at all?* Nothing requires the `content` of a `tool_result` to be JSON. The wrapper earns its place for two reasons. Its single key states unambiguously to Claude that the client received invalid JSON, and its value retains the input as received, which helps with debugging.

*How is it sent?* The object is serialized to a string and placed in `content` of a `tool_result` block that has `is_error` set to `true`.

*How is it built?* A JSON library should produce it, for instance `json.dumps({"INVALID_JSON": raw_input})` in Python, where `raw_input` is the rejected text. String concatenation does not escape the quotes and special characters that the bad input may contain, whereas a library does so correctly.

*Where does the pattern stop?* It does not cover a strict tool call whose content block stays open, which can happen with the input cut short. For that case the client drops the call from its following request and sends no wrapper for it.